One sentence, or one table line, is the allowance for topics that describe the simulation's mechanics without shifting the forecast. Monte Carlo error gets that much, and so do the two-seed check and implementation housekeeping. Powering at the expected effect is treated the same way when conditional power is about 0.99. The exception is a topic that actually moves the estimate, which alone may have its own subsection. Anthropic's Clinical Trial Forecast skill (anthropics/life-sciences repository) sets this limit in its report style guide.